**Q: So I asked Claude Science for an animation in my own chat, on my laptop, and when I select it I just get text instead of something that plays. Do I need to ask for it all over again?**

Reload the page. When a Claude Science animation opens as text in your own chat in Claude, reloading is the fix.

Other causes of a result opening as text have different remedies. A phone or tablet shows only a picture or text, so use a computer. A file over 10 MB calls for asking Claude for a smaller one. On a Team or Enterprise plan, an Owner should check that **Artifacts** is on.